**How do I see who a plugin has been shared with through the organization API?**

Use the List Plugin Shares endpoint in the beta organization API on the Claude Platform. It is a GET request, and the path carries the ID of the Plugin you want to inspect in place of `{plugin_id}`:

```
GET /v1/organizations/plugins/{plugin_id}/shares
```

The endpoint applies to a member-owned Plugin, meaning one whose owner is a member of the organization. It lists the shares that this owner has given for that Plugin. Results are ordered by when each share was granted, with the most recently granted share first, so the top of the list shows the owner's newest share.